A request like "cars that are safe in the snow" names no make, model or price, yet it can serve as a search for vehicle listings in Claude. So can "great family cars" or "reliable commuter vehicles." Shoppers who already have exact requirements can instead search by specific criteria like mileage, price, make or model. Both kinds of search, by broad need and by specific criterion, are offered by CarGurus, a car-shopping plugin in the Claude marketplace.